Comparing two strings side by side solved a puzzle for a developer at a wedding-venue booking site. Her vendor-outreach agent wouldn't save with a newer Claude model, so she looked at how the model's IDs begin in AWS and at the prefix configured on her agent server. They didn't line up.

Her server is self-hosted Claude Managed Agents on the `bedrock` provider, and the configured prefix is the `model_id_prefix` setting. When a model has no Amazon Bedrock inference profile whose ID starts with that prefix, Bedrock is listing the model under another ID. The server may then not find the model, and saving an agent that names it fails with `model is not supported`.

She maps the model ID in the server's settings and restarts the servers. Had the prefix matched, an unreadable model list would be the other cause to check.